**Q: I'm building in Python. The FastMCP that the mcp-server-dev plugin recommends is the one that comes inside the official `mcp` SDK, isn't it?**

No, those are different. The plugin's `build-mcp-server` skill recommends FastMCP 3.x, which is jlowin's package, published on PyPI as `fastmcp`. The skill explicitly distinguishes it from the frozen FastMCP 1.0 that is bundled in the official `mcp` SDK.

FastMCP 3.x is the skill's recommendation in two situations: when the user prefers Python, or when the server wraps a Python library. The skill describes the framework as decorator-based with very low boilerplate. Its default choice otherwise is the official TypeScript SDK, `@modelcontextprotocol/sdk`.